**Adding MCP development skills to a different coding agent**

Developers whose coding agent is something other than Claude Code can still get skill-guided help with a Model Context Protocol (MCP) server. They can look in their agent's own catalog of skills or extensions, or install by hand, cloning each skill directory (its `SKILL.md` file and `references/` folder) into the place where the agent keeps skills. Those directories belong to the `mcp-server-dev` plugin and are found at `plugins/mcp-server-dev/skills` in the GitHub repository `anthropics/claude-plugins-official`.